**Q: I'd love for Claude to build dashboards in Amplitude for us, and not only read numbers. Can Claude Tag do that?**

Yes, through the **Sign in to Amplitude as Claude** route of the Claude Tag Amplitude connector. Claude then reaches Amplitude through Amplitude's hosted MCP server and uses its MCP tools, which can create and edit content as well as read it. Those tools work with charts, dashboards, cohorts and experiments.

Three conditions apply. You need a dedicated Amplitude user to sign in as. Claude acts with that user's roles and project access, and anyone in a channel where the connector is on can ask Claude to use it. Finally, the route connects only to the MCP server for Amplitude's US data center:

```
https://mcp.amplitude.com/mcp
```

Organizations hosted in Amplitude's EU data center use the API key route instead.